`xhigh` appears among the documented effort values on Claude Platform, and it is the one chosen for Anthropic's Python example of an orchestration mode, a session switch for default fan-out to parallel subagents.

```python
MODEL = "claude-opus-5-6"
EFFORT = "xhigh"
```

The example sets this effort at the top level of each request, a placement that requires no beta header. The mode does not rely on an undisclosed setting, because no hidden level exists above the documented ones.